More than 60 finance processes automated, built largely by the finance team itself, is one sign of how far Claude use reached beyond engineering at League. Designers at the healthcare company now ship fixes directly, a practice that started when a designer who kept spotting UI bugs was told to ask Claude to open a pull request. No mandate drove this: colleagues asked for access after seeing in Slack the results of overnight tasks the chief operating officer had scheduled. In Anthropic's case study, League CTO Dan Galperin described everyone as becoming a product developer.